A newer nonprofit with a short financial history need not be marked high-risk automatically if the funder reviewing it focuses on emerging organizations and changes its settings accordingly. Funders can make that kind of adjustment because evaluation parameters are configurable around each organization's grant-making philosophy in Grant Guardian, the Claude-powered financial due diligence tool built by the Patrick J. McGovern Foundation.